# Briefing: Tools in the Figma Connector for Claude

**What is provided.** The Figma connector for Claude, which is the Figma MCP server, provides nine tools. The Claude marketplace lists them in this order:

1. `generate_diagram`
2. `get_design_context`
3. `get_screenshot`
4. `get_metadata`
5. `create_design_system_rules`
6. `get_variable_defs`
7. `get_code_connect_map`
8. `get_figjam`
9. `whoami`

Six of the names begin with `get_`. The other three are `generate_diagram`, `create_design_system_rules` and `whoami`.

**A limit to know.** According to the marketplace listing, `get_screenshot` is currently limited to returning a description of screenshots in Figma when it is called in Claude and Claude Code. The note links to Figma's developer terms at https://www.figma.com/legal/developer-terms/. None of the other eight tools is named in that note.

**Diagramming.** Among the key features is one titled "Map your flows with diagrams." The server can take prompts written in Claude and turn them into diagrams in FigJam. Flow charts and Gantt charts are the named examples, and other diagram types are possible as well.

**Component reuse.** Another key feature is titled "Code smarter with Code Connect." Code Connect information is what the server draws on to tell AI agents which components already exist. The listing claims that reusing a team's actual components in this way boosts output quality.